**Q: New to this. I've cloned cwc-workshops and want the Agent Battle Minecraft bot running. What do I install and start, in what order?**

Install Java 21 on the host and the bot's Node dependencies first. Then start the Minecraft server, and then the bot:

```bash
sudo apt-get install -y openjdk-21-jre-headless && cd bot && npm install
./server.sh &
node bot.js &
```

The first line installs the Java runtime, moves into the `bot` directory and runs `npm install` there. On its first run, `./server.sh` downloads the Minecraft server jar, which is about 50 MB. These are the first three of the "five commands from clone to moving bot" in the Agent Battle bot README; the remaining two read the bot's state and send it an action.